Late on a Friday, freelance developer Jonas wants a quick look from his terminal at the agents he has set up for a bakery chain's ordering tool. He has an API key in his shell and no wish to write a program for it.

One curl command against the Claude API is enough. List Agents, part of the Managed Agents beta, answers `GET` requests at `https://api.anthropic.com/v1/agents`. With his key stored in the environment variable `ANTHROPIC_API_KEY`, Jonas runs:

```bash
curl https://api.anthropic.com/v1/agents \
    -H 'anthropic-version: 2026-10-21' \
    -H 'anthropic-beta: managed-agents-2026-04-01' \
    -H "Authorization: Bearer $ANTHROPIC_API_KEY"
```

The key travels as a bearer token in the `Authorization` header, which uses double quotes so that the shell expands the variable. With no query parameters, the response holds up to 20 agents and leaves out archived ones.